**The `/statusline` command in Claude Code**

`/statusline` set up the customizable status line that Claude Code 1.0.71 introduced on August 7, 2025. It let users add their terminal prompt to Claude Code.

```
/statusline
```

Two later releases extended the status line input, meaning the data supplied to the status line. Version 1.0.85 (August 19, 2025) included session cost info in it, and version 1.0.88 (August 22, 2025) included `exceeds_200k_tokens`.